Staff at a regional newspaper finish signing in to the archive search tool in their browser, yet the app refuses the result. The help-desk lead knows that the login passes through a second company hostname before it returns to the app.

This is a referrer rejection in Claude Desktop on 3P. The app accepts the authorization URL's host as the referrer of the OAuth sign-in callback, and `oauth.additionalRedirectReferrerHosts` adds more. It is set on the tool's entry in `managedMcpServers`, the managed list of MCP servers, when the entry uses its own OAuth client. If the app rejects the callback because of its referrer, the app log names the rejected host, and that is the hostname to add. The value is one string of space-separated hostnames, not an array:

```json
"oauth": {
  "clientId": "<client-id>",
  "authorizationServer": ["<issuer-url>"],
  "additionalRedirectReferrerHosts": "sso.example.com mfa.example.com"
}
```